**Which MCP mechanism fits a missing input?**

Suppose a Model Context Protocol (MCP) server looks up a customer and finds two matching records, or is about to delete something and needs a confirmation. The user has to make that call in the middle of the request, and the mechanism for asking is elicitation, through which a server requests specific information from the user by way of the client. When the needed value is something the model can pull from the conversation, the server should declare it as a tool parameter instead. This guidance applies to MCP protocol version `2026-07-28`.